**Restricting what Claude Code can reach across an organization**

An administrator who needs to limit the tools Claude runs, the commands it executes, the servers it uses, and the network destinations it contacts needs policy that outranks each developer's own configuration. That policy can be pushed from the Claude admin console, distributed by a mobile device management (MDM) system, or written to a file on each machine. In Claude Code this organization-level layer is called managed settings, and it wins over local developer settings except in a few security-sensitive cases.